Buyers on a used-boat marketplace see condition summaries that Claude writes from sellers' listings, with no way to question the model. The company has Legacy zero data retention (Legacy ZDR) and wants to keep it while moving to a model that requires data retention, called a Covered Model.

Because outsiders use the product, the data retention exemption doesn't apply. Two routes to supported Covered Models under Legacy ZDR exist, and the choice comes before Finish setup in the Enterprise Frontier Safeguards (beta) application:

- Accept separate terms, which the Verification Portal offers after approval once an organization is set to **Customer use**.
- Ask the account team or Anthropic support for the same access without the terms.

The second route is only for companies with no promptable offering (outsiders prompting the model for open-ended responses). If the marketplace had one, only the terms remain, and only eligible customers may get the access.